Sofia defined two resources on her Model Context Protocol (MCP) server, `docs://documents` and `docs://documents/{doc_id}`. After opening the MCP Inspector, the web tool for testing a server, she finds only the first in the main list and suspects that the second failed to register.

She is looking in the wrong place, because the Inspector separates the two resource types. Direct resources, whose URIs are static and parameter-free, appear in the main "Resources" section. Templated resources, whose URIs include parameters such as `{doc_id}`, show up under "Resource Templates".

Sofia should check "Resource Templates" for the second one. Clicking any resource tests it and displays the exact response structure her server returns, so she can verify both kinds from the same interface.